**`/login` and clearer cloud-session errors in Claude Code 2.1.273**

`/login` became the command that Claude Code told users to run when a cloud session couldn't be created because their Claude login had expired or been revoked; this arrived in version 2.1.273 (September 15, 2026). The release also improved the cloud-session GitHub error. For an IP allow list, a suspended app installation or SAML single sign-on, the error showed that cause in place of a generic install hint.